**"Prior art" and "two or three approaches" in a design-doc prompt**

Two instructions in a Claude Cowork design-doc prompt each have a specific effect. An explicit request for prior art sends Claude to search the team's wiki and past RFCs (earlier design proposals), so the doc cites what has been tried before. A requirement for two or three approaches produces a real trade-off table, where otherwise the result could be a sales pitch for the first idea.